**Is it everyone, or just two people?**

Fatima supports staff at a university research institute that provisions its Claude Console organization from OneLogin with SCIM. She has two tickets from people who can't reach their seats after signing in, and she must decide whether to touch the app's configuration or only those accounts.

The scope of the email mismatch tells her where to look, on Console organizations and Enterprise plans alike. If most or all provisioned people share the same email format mismatch, the problem is systemic, and the fix is in the identity provider's (IdP's) SCIM attribute mapping, the setting that decides which field Claude receives as email. If only one or two people are affected, the issue is likely specific to their accounts. Fatima then opens Users → [Affected User] → User Info and checks both Username and Email. A Username that isn't a valid email may mean SCIM is sending an invalid or non-matching value.